**Q: Preprocessor convention for per-framework code in the Anthropic C# SDK?**

Use `#if NET` and `#if !NET`. That pair is the convention in anthropics/anthropic-sdk-csharp for splitting code by target framework (TFM), which comes up because the libraries multi-target modern .NET plus `netstandard2.0`. Wrap the directive around just the fragment that differs between targets. The repository's CLAUDE.md also warns that the `*_OR_GREATER` symbols are easy to misjudge, so check which targets actually define a given symbol before relying on it.